**One question in a long cached chat needs Claude to work harder than the rest. How do I ask for that without paying to rebuild the cache?**

You have two cache-safe options on the Claude API. Append per-message effort, or add guidance to the latest user message, such as a line asking Claude to check the problem carefully. Either way, the cached tools, system prompt and messages are all kept.

The approach to avoid is changing the top-level effort between requests. That can miss the cache for messages on every model, which in a long chat is the history you wanted to reuse. On Claude Opus 5, Claude Sonnet 5, Claude Fable 5, Claude Mythos 5 and earlier models, it can also miss the cached tools and system prompt.